**My eval for a Claude API app is a bit rough, but if I iterate on the prompt enough times the flaws should average out, right?**

They won't average out. Hillclimbing, meaning repeated rounds of changing a prompt or configuration and keeping whatever raises the eval score, multiplies the misdirection when the eval is broken. Each round is steered by the same faulty signal, so what you "improve" is an artifact of the eval, not the real performance of your Claude application. The score rises and you end up with nothing worth shipping. Check that the eval is sound first, and start the hillclimb only after that.